Implementers normally get twelve months or more to move off a deprecated Model Context Protocol feature before it can be removed. To work out when that period starts, look at the release of the revision in which the feature first appears as Deprecated, and ignore the day its deprecation SEP became Final. One exception exists: Core Maintainers can approve a shorter period, still at least ninety days, when the feature presents an active security risk. SEP-2596, created 2026-04-17 and Final, names this period the minimum deprecation window.